A translation batch should not stall because a lookup came back empty. If an implementer finds no row for a site in `migration/inventory.tsv`, the steps are to flag the omission, choose the target language's most conservative representation, leave a `TODO(port):` marker stating the open question, and continue. The conservative translation and marker are the UNKNOWN rule, and the Claude Code Migration Kit's rulebook template, `templates/RULEBOOK.md`, classifies the missing row itself as an inventory bug.